An on-call chat bot lets an engineer tick several pending actions from an infrastructure agent and add a note such as "go ahead". The bot bundles the approvals and the note into one request, and the team's self-hosted Claude Managed Agents server rejects it with a `400` error.

Each approval is a `user.tool_confirmation` event, and a self-hosted server requires every such event to travel in its own request. Sending it together with another confirmation, a message, or a tool result triggers the `400`. For three ticked actions and a note, the bot should make four requests: three that each carry a single `user.tool_confirmation`, and one for the `user.message`. Sessions with async tools aren't subject to this limit.